**After `WithRawResponse.Messages.CreateStreaming`, I went looking for `Deserialize()` like I use with `Create`. Is that the right method for a stream?**

For streams, the Anthropic C# SDK's method is `Enumerate()`. `Deserialize()` belongs to non-streaming raw responses. `WithRawResponse` is the prefix that exposes HTTP details such as headers and status code, and when you apply it to a streaming Claude API call, `Enumerate()` deserializes the response to an `IAsyncEnumerable`. Loop over it with `await foreach`:

```csharp
using System;

var response = await client.WithRawResponse.Messages.CreateStreaming(parameters);
await foreach (var item in response.Enumerate())
{
    Console.WriteLine(item);
}
```

Here `client` is an `AnthropicClient` and `parameters` holds the request. You await `CreateStreaming` once to get the raw response, and the loop then reads the streamed items.